**We turned on `disableWorkflows`, so I figure Code Review and `/ultrareview` are blocked too. Am I right?**

Only under one condition. Claude Code 2.1.285 changed Code Review's pull request reviews and `/ultrareview` so that they run even when `disableWorkflows` is on. The exception concerns the machine that runs the review: if that machine has `disableWorkflows` set by its own administrator, through MDM or the managed-settings file, the change doesn't apply there. What decides the outcome, then, is who set `disableWorkflows` and on which machine, not simply whether the setting is on.